A script that rotates or removes Claude Tag Bundle credentials may meet entries it can't change, such as credentials whose type the API is unable to add. The beta Claude Tag API for Claude Enterprise organizations can't update or delete those. To spot them, check for a `true` value in the field spelled `ReadOnly` in C# and Go, `readOnly` in Java and PHP, and `read_only` otherwise.